`/plugin` in Claude Code v2.1.299 or later shows a note when the built-in guard (`sec-default@builtin`) passes over hooks of a user's mod. It appears in the plugin's details and in the **Errors** tab, naming each hook as the mod registered it:

```text
Its hooks on classic.Stop, prompt.section do not run here: where an organization manages Claude Code, these events pass over the plugins you install
Only a plugin that counts as your organization's own runs hooks on these events. An administrator sets that up in managed settings
```

Some skips produce no note, such as `tool.describe` on the descriptions of the organization's tools.